**Before I touch the `values.yaml` of our MCP tunnel chart, is there a command that lists the options, and any trap to know about?**

Run `helm show values` with the address of the Claude Enterprise MCP tunnel chart, the same address used to install the chart. It prints all of the chart's values.

The trap is a repeated key. If `values.yaml` contains the same key twice, Helm keeps only the last block and gives no warning. Suppose the file has one `gateway` block with your proxy configuration and a later one with just `drainSeconds`: the first block is dropped silently. Write each key once, and add new settings inside the block that already exists.